Marketplace analyst Wen gets the same Slack message several times a week: can she pull last month's orders by region and make a chart? She runs the query, exports the result, builds the graph and pastes a screenshot back.

With Claude Tag, Claude in Slack, her teammates can mention `@Claude` with the question instead. For analysts and data-adjacent teams, Claude runs warehouse queries and returns charts. Querying the warehouse requires a connection, a tool an admin linked for the channel, and it must be BigQuery, Snowflake or Redshift. There is one exception: charts made from Slack history alone need no connection. If Wen only wants to chart figures that people have been posting in the channel, Claude can do that without the warehouse. For the order data, an admin has to add the warehouse connection if it is missing.